**Federation rules for multiple Kubernetes namespaces**

A federation rule in Workload Identity Federation maps matching Kubernetes service account tokens to an Anthropic service account for Claude API access. When workloads in several namespaces need that access, each namespace gets its own rule and its own Anthropic service account, instead of one rule being widened. The rule for the `inference` namespace contains these fields:

```json
{
  "match": {
    "subject_prefix": "system:serviceaccount:inference:inference-worker",
    "audience": "https://api.anthropic.com"
  },
  "target": {
    "type": "service_account",
    "service_account_id": "svac_..."
  }
}
```